`ZoomVideoSDKVideoAspect_Original` is the default aspect that the Zoom plugin's `ScreenShareManager` example passes to `subscribeWithView` when a screen share starts in the Zoom Video SDK on Windows. The example makes one exception: a share of type `ZoomVideoSDKShareType_Camera` gets `ZoomVideoSDKVideoAspect_PanAndScan`, because, in the example's words, a camera share "might benefit from pan-and-scan".

```cpp
ZoomVideoSDKVideoAspect aspect = ZoomVideoSDKVideoAspect_Original;
if (type == ZoomVideoSDKShareType_Camera) {
    // Camera share might benefit from pan-and-scan
    aspect = ZoomVideoSDKVideoAspect_PanAndScan;
}
```